No grade changed when 84 scored rows were regraded from their traces on 2026-10-09, even though that day's grader treats extra writes more strictly than the grader used during the run. The rows belong to a record whose results, traces, diff and `run.json` files were left untouched afterwards. The single later edit removed measured results and the findings based on them from `plan/PLAN.md` and the write-up. This is the as-tool example run of the support-desk example in anthropics/single-agent-loop-kit.